When 404 Not Found comes back from the Compliance API with a message naming a resource, the usual meaning is that the resource was deleted or never existed. A queue-processing job should then take that item off its queue instead of retrying it. The rule is "usually" and not "always," because some 404 responses are exceptions and mean something else.